During review of a new Agent Skill, three quick questions catch a bad name. Does it fail to say what kind of help it gives? That is a vague name, like `utils`, `tools` or `helper`. Does it point only at a broad category of material? That is an overly generic name, like `files`, `data` or `documents`. Does it include `claude` or `anthropic`? Those two are reserved words that the `name` field in `SKILL.md` cannot contain, so `claude-tools` and `anthropic-helper` are both out.